On a Windows laptop, frontend developer Arjun has Claude start a local preview server during a session. Later Claude Desktop updates, and his browser can no longer reach the server, which used to survive updates.

His company's third-party deployment installs the app as an MSIX package, a Windows installer format, and the server was started through Git Bash. Claude Desktop v2.31226.1 (2026-10-09) changed exactly this case: on MSIX installs on Windows in third-party deployments, programs started through Git Bash in a session ended when the app updated instead of staying open.

So the stopped server is expected behavior, and Arjun needs to start it again after the update. He should expect the same for any other program started through Git Bash in a session. The change was listed for third-party deployments only; that release had no user-facing changes under General, Code or Cowork.